# Worked example: moving a Zoom Video SDK sample project onto a Windows machine

A developer copies a React Native sample project out of the Zoom Video SDK sources and wants to build it for Android on Windows. She follows the React Native setup guide in the Zoom plugin, a partner-built plugin in Anthropic's knowledge-work-plugins GitHub repository.

Her first decision is where to put the copy. She skips her usual deeply nested projects folder and uses `C:\temp\rn-video-sdk-example`, the guide's own example of a short path. The guide warns that deep nesting can make native CMake/Gradle builds unstable, and it cites reanimated build trees and repeated `build.ninja` regeneration as examples.

Next she looks at the dependencies and finds this entry:

```
"@zoom/react-native-videosdk": "../"
```

That relative reference may stay only if the parent package exists at exactly that location, and in the new folder it does not. A fresh project would get the wrapper with the guide's basic command:

```bash
npm install @zoom/react-native-videosdk
```

For a copied project the guide calls for a concrete version, to avoid resolution failures in Metro, React Native's bundler. She installs the version that the guide gives as its example:

```bash
npm install @zoom/react-native-videosdk@2.4.5
```

Her last check is that the app is wrapped in the provider component, as the guide shows:

```tsx
<ZoomVideoSdkProvider
  config={{
    domain: 'zoom.us',
    enableLog: true,
    appGroupId: '<ios-app-group-if-needed>',
  }}
>
  <App />
</ZoomVideoSdkProvider>
```

The `appGroupId` placeholder stands for an iOS app group, which is provided if needed.